**`egress-check.sh` and its two runs**

`egress-check.sh` is the egress check script for Claude Code's self-hosted Agent Proxy, which is in public beta. It tests that the proxy answers and that other paths, such as DNS, outside hosts and cloud metadata, are blocked for a self-hosted runner. You run it twice, in a fixed order. The first run is a control run outside the runner egress rule, the rule that limits what runners can reach. The second run happens under that rule, either on a throwaway Linux VM or in a new Kubernetes pod.